Two colleagues at a meal-kit company disagree over a spreadsheet. Their ingredient-substitution helper, a Python service, keeps inference in the US on the Claude API and pays a surcharge for it. One of them believes the surcharge will change once the service moves to Claude Models on Google Cloud (Anthropic managed), the Anthropic-operated Claude API billed through Google Cloud Marketplace.

The surcharge stays as it is. US-only inference is requested with `inference_geo: "us"` on each request, and it carries a 1.1x price multiplier on this platform, the same 1.1x as on the Claude API. That row of the spreadsheet can be carried over unchanged.

The match covers the multiplier only. It doesn't establish that the Claude API's first-party per-token prices apply on this platform, so the team should confirm the base rates separately before multiplying them by 1.1.